**Retrying `503` in the Plugins API**

`503` from the Claude Enterprise Plugins API usually marks a temporary failure. Retry it with backoff, cap the attempts at a limit you choose, and do so only for requests that are safe to repeat. After a `500`, a `503`, or a lost response, the safe ones are reading, validating, changing the served version, and setting an installation setting or a marketplace default. An upload is different, since it might already have been stored.